A draft trial protocol's key parameters, such as its study design, enrollment target, primary endpoint and duration in months, are kept in structured form by the clinical-trial-protocol skill in the anthropics/healthcare GitHub repository. The same record names the intervention by ID and name, gives the protocol date, sets the version to "1.0 Draft" and states whether the regulatory pathway is IDE (devices) or IND (drugs):

```json
"protocol_version": "1.0 Draft",
"regulatory_pathway": "[IDE or IND]"
```

Claude writes this roughly 1KB record during Step 2, Protocol Foundation, and saves it as `waypoints/02_protocol_metadata.json`.